**Q: Our Claude Opus agent falls short of our quality bar on long, multi-step jobs. My manager says to jump straight to Claude Fable 5.2. Is there anything we should try first?**

Raise the effort first. Rerun your evals on the latest Claude Opus model at a higher effort setting, and move to Claude Fable 5.2 when those results still don't meet your requirements. The latest Claude Opus model is the recommended starting point for most workloads.

If the gap remains, your job matches what Claude Fable 5.2 is built for: demanding reasoning and long-horizon agentic work, meaning tasks an agent carries out over many steps. Its Claude API model ID is `claude-fable-5-2`.